**Will 150 video stills fit in a single call?**

A set of 150 PNG stills is too many for a claude.ai turn, which takes 20, and for a model with a 200k-token context window, which takes 100 per API request. Other models accept up to 600. Because 150 exceeds 20, a stricter per-image dimension limit kicks in; keeping both sides at or below 3,000 px stays within it on all platforms. PNG is supported, along with JPEG, GIF and WebP. Each file and the whole payload also face size caps. These are Claude vision's request limits.